**The overlap window in a Managed Agents session's event log (Java SDK)**

A Managed Agents session records what happens in it as events: agent messages, tool calls and status changes. The Java SDK exposes these under its beta namespace through two calls, and each call covers a different stretch of time. `client.beta().sessions().events().list(session.id()).autoPager()` walks through the past, meaning events that the session has already produced. `client.beta().sessions().events().streamStreaming(session.id())` follows the present and delivers live events over SSE (server-sent events). A client that reconnects in the middle of a session uses both.

The two views are joined by overlapping them. The stream is opened first, inside try-with-resources, and it buffers events while the history is being read. Only after the history loop ends does the client begin to consume the stream.

```java
try (var stream = client.beta().sessions().events().streamStreaming(session.id())) {
    var seenEventIds = new HashSet<String>();
    for (var past : client.beta().sessions().events().list(session.id()).autoPager()) {
        // put each past event's id into seenEventIds
    }
    for (var event : stream) { // direct iteration needs Java SDK 3.3.0+
        // skip ids already in seenEventIds, handle the rest
    }
}
```

Overlap has a consequence: one event can arrive twice, once in the listing and once on the stream. The event `id` identifies such duplicates, so the `HashSet<String>` is filled from history before any live event is handled.

History serves a second purpose besides supplying ids. A tool call whose evaluated permission is `ask` has paused for the client's decision. When the listing contains such a call with no confirmation and no result, the call is still waiting. The reconnecting client has to answer it, in the same way that the ordinary streaming loop answers paused calls.